A home-renovation estimator lost its cost breakdowns and its customer messages in mid-June 2026, yet its permit checklist kept running for seven more weeks. The owner wants to know why three Claude API features failed on two different days.

They fell under two notices. On April 14, 2026, a single notice deprecated Claude Opus 4 (`claude-opus-4-20250514`, used for breakdowns) and Claude Sonnet 4 (`claude-sonnet-4-20250514`, used for messages), and both were retired on the Claude API on June 15, 2026. Claude Opus 4.1 (`claude-opus-4-1-20250805`, used for the checklist) received its own notice on June 5, 2026 and was retired on August 5, 2026. After retirement, the Messages API returns a 404 `not_found_error`.

To restore service, the owner moves both Opus features to `claude-opus-4-8` and the messages to `claude-sonnet-5-5`, which are the recommended replacements.